**Does Claude catch scheduling mistakes before it hands me the content calendar?**

It is instructed to. The social-content-engine skill, one of the skills in Anthropic's Small Business plugin, tells Claude to flag calendar conflicts before presenting the calendar. Three kinds are named:

- two posts on the same day for the same product
- a promotional post landing on a holiday
- a sale post dated after the sale ends

For example, if a draft row advertised a sale and carried a date later than the sale's final day, Claude would point out the problem. The check happens ahead of the presentation, so the owner sees the warning when reviewing the plan.